**Q: I'm creating a Console Admin API key and can't find a checkbox for the Safety Cases scopes. Where is it hiding?**

There isn't one. On Claude Platform, an organization admin creates the Console Admin API key with no scopes to select, and the key picks up `read:compliance_review_cases` and `write:compliance_review_cases` automatically. Those are its scopes for the Safety Cases API, which is in beta and is part of the Compliance API.

What decides the outcome is when and where the key was created:

- A key created while the API is available to your organization gets both scopes.
- A key created earlier never gains them, so create a new one.
- A key that belongs to a test organization doesn't get the access.

Because every qualifying key gets this access, limit who can create and hold these keys.